For each of 12,000 plants, a nursery's label generator trims its horticulture manual down to the relevant chapter and writes a custom instruction line. Only some requests mark the manual text for reuse. The bulk job rarely benefits from caching.

That tailoring works against prompt caching in the Message Batches API. Cache hits become more likely when every Message request in the batch includes identical `cache_control` blocks and when the requests share as much cached content as possible. The generator can give every request the same `system` messages and the same long document, and move the per-plant detail into the user message:

```python
system = [
    {"type": "text", "text": "You write plant care labels."},
    {
        "type": "text",
        "text": "<the full horticulture manual>",
        "cache_control": {"type": "ephemeral"},
    },
]
```

This raises the odds without guaranteeing hits, which are best-effort in batches because requests run asynchronously and concurrently.